**Q: Can Claude make a trip plan I could actually use on my phone while walking around, or is it just a list of sights?**

Claude can build a day-by-day itinerary designed for use during the trip itself. The document is formatted for mobile and includes realistic timing, navigation tips, and addresses that work with map apps. It also lists alternatives for when a first choice is full, so it helps in the moment when you are out and deciding what to do next. Claude Academy lists this use case, creating a daily travel itinerary, as a personal task in Claude that takes about 15 minutes.